A required field with only one possible value is treated as a constant in the Claude API SDK releases for API version `2026-10-21`. Five languages are affected: C#, Go, Java, PHP, and Ruby. Nothing changes on the wire, since requests and responses carry the same JSON. What disappears from the SDKs is the dedicated single-member enum type that each such field had in earlier versions, known as a one-value enum.